The `agent` and `environment` objects that Python's `client.beta.agents.create(...)` and `client.beta.environments.create(...)` return in Claude Managed Agents (beta, header `managed-agents-2026-04-01`) are reusable. The agent holds the model, system prompt and tools, and the environment sets the networking and runtimes. Each is created once, and any number of sessions can then refer to them. The Claude Agent SDK differs: its `ClaudeAgentOptions(...)` object (`options` in TypeScript) is constructed anew for each run.

```python
for task in tasks:
    session = client.beta.sessions.create(
        agent={"type": "agent", "id": agent.id, "version": agent.version},
        environment_id=environment.id,
    )
```